# How the ip-legal cold-start interview writes a practice profile

The cold-start-interview skill of the ip-legal plugin, in Anthropic's claude-for-legal repository, gives Claude these instructions for turning interview answers into a practice profile.

1. **Re-read the shared documents first.** Part 3 of the interview collects practice documents such as the portfolio, templates, playbook and OSS (open-source software) policy. Claude is told to read them again before writing and not to rely on memory from earlier in the conversation.

2. **Follow the template.** The structure comes from `${CLAUDE_PLUGIN_ROOT}/CLAUDE.md`.

3. **Use the user's words where possible.** The skill describes the profile as a document about the user's practice, one they will read and edit, and says "it is not a config file."

4. **Choose one work-product header.** The `## Outputs` section carries a single header, picked from what `## Who's using this` says. A lawyer gets the privileged/work-product header and a non-lawyer gets the research-notes header. Writing both variants is ruled out.

5. **Shape the approval matrix to the practice setting from Part 0.** A solo or small firm gets a consult-based matrix. In-house, midsize and large practices get an approver chain. The two forms are not to be mixed.

6. **Save the files**, creating parent directories as needed:

```
~/.claude/plugins/config/claude-for-legal/ip-legal/CLAUDE.md
~/.claude/plugins/config/claude-for-legal/ip-legal/portfolio.yaml
```

The first path holds the profile. The second is seeded with the extracted registrations if the user shared a portfolio export.